**What should my refusal parser expect in the credit fields when Resumable Messages is on?**

*Defining types for `stop_details` and I'd rather not guess.*

Expect `null` in two places. When a Claude Messages API request with `resumption` turned on is refused, both `fallback_credit_token` and `fallback_has_prefill_claim` come back as `null`. Those fields belong to the fallback credit beta (`fallback-credit-2026-07-01`): the first normally holds the token that discounts a retry on another model, and the second says whether that model can continue the partial answer. With Resumable Messages there is no such token to collect, so make both fields nullable and don't treat the empty values as a fault.

The saving is still available to you. For resumable requests, the resumption token gives the same credit when you retry on another model.